At Rafael's agency, deployment scripts read AWS credentials from in-house variable names: `MY_KEY_ID`, `MY_SECRET_KEY`, and `MY_SESSION_TOKEN`. He administers Claude Code for the team and needs to tell its sandbox which variable plays which role.

An entry in `sandbox.credentials.awsPairs`, set in user or managed settings, makes that mapping so the sandbox proxy can re-sign SigV4 requests. Each entry has `accessKeyIdVar` and `secretAccessKeyVar`, and optionally `sessionTokenVar`:

```json
{
  "sandbox": {
    "credentials": {
      "awsPairs": [
        {
          "accessKeyIdVar": "MY_KEY_ID",
          "secretAccessKeyVar": "MY_SECRET_KEY",
          "sessionTokenVar": "MY_SESSION_TOKEN"
        }
      ]
    }
  }
}
```

The pair only names variables. Each one must also be a whole-value `mask` entry in `sandbox.credentials.envVars`, without `extract` or `decode`. A variable can fill only one slot across all pairs, so a second pair for a client account needs its own variables.